A researcher starts a long literature-tagging run on Friday evening and comes back on Monday to find it died during a capacity outage on the first night. She has been considering a shell loop that restarts the script whenever it exits.

Unattended Python Agent SDK runs that must outlast longer outages can use `CLAUDE_CODE_RETRY_WATCHDOG=1`. With this environment variable set, Claude Code keeps retrying transient capacity errors.

```python
from claude_agent_sdk import ClaudeAgentOptions

options = ClaudeAgentOptions(env={"CLAUDE_CODE_RETRY_WATCHDOG": "1"})
```

Ordinarily `CLAUDE_CODE_MAX_RETRIES`, the maximum number of API retries, defaults to `10` and is capped at `15`. On Claude Code v2.1.199 or later, setting the retry watchdog removes that cap, and the default retry count for other transient errors becomes `300`.